**Q: I only know a channel's Slack ID. Do I have to page through the whole Claude Tag channel list to find it?**

No. Add `slack_channel_id` to the channel list request in the Claude Tag API (beta, Claude Enterprise organizations only), and the request looks up that one channel without paging. As a query parameter, `slack_channel_id` takes Slack's own channel ID, which starts with `C` or `G`, not the `slch_` ID that this API issues.

In this mode the request ignores the cursor (`page`) and any valid `limit`, and the response has no cursor. The parameter is `slackChannelId` in the Java SDK, `slackChannelID` in PHP, and `SlackChannelID` in C# and Go.